**Why an MCP client should not act as the third-party OAuth client**

Letting an MCP client fetch user tokens from a third-party authorization server is tempting, but it turns the MCP server into a token passthrough server, a pattern that MCP's security best practices explicitly forbid. Payments raise a similar problem, since the client would have to carry out PCI-compliant payment processing, something not wanted as a requirement for MCP clients. These two objections are why SEP-1036, the Model Context Protocol proposal created 2025-07-22, has such interactions bypass the client through URL mode elicitation. Current requirements are in the MCP specification.